**Support ticket: "My Claude Managed Agents session won't take my resources"**

*Customer.* I use the Python SDK with Claude Managed Agents (beta). I have two live sessions, one on a self-hosted environment and one that is not self-hosted. I want each to get a file, a GitHub repository and a memory store. My script calls `client.beta.sessions.resources.create`, and nothing works.

*Reply.* Three separate rules are involved.

First, the method name. The Python and TypeScript SDKs attach a resource with `client.beta.sessions.resources.add`; the name `create` is not used for this. Its siblings are `retrieve`, `update`, `list` and `delete`. Under the hood, `add` performs AddResource, `POST /v1/sessions/{session_id}/resources`.

Second, the types that AddResource handles. It attaches a `file` or a `github_repository` resource. For your session that is not self-hosted, switching to `add` covers the file and the repository. For the self-hosted session, both types are rejected, so renaming the method will not get them attached there.

Third, timing for memory stores. A `memory_store` resource attaches only at the moment the session is created. Neither of your running sessions can gain one through AddResource. Start a new session and include the memory store at creation. On self-hosted environments, `memory_store` is also the one resource type accepted at all.

Applied to your case:

| Resource | Session that is not self-hosted | Self-hosted session |
| --- | --- | --- |
| `file` | `add` it now | Rejected |
| `github_repository` | `add` it now | Rejected |
| `memory_store` | Only when creating a session | Only when creating a session |

Afterwards, `client.beta.sessions.resources.list` shows what a session has attached.